**I'm writing a parser for the MCP OAuth validation result. What shape should I expect?**

In Claude Managed Agents (beta), the `mcp_oauth_validate` endpoint, which diagnoses refresh failures on `mcp_oauth` vault credentials, returns a `vault_credential_validation` object such as:

```json
{
  "type": "vault_credential_validation",
  "credential_id": "vcrd_01ABC...",
  "vault_id": "vlt_01XYZ...",
  "validated_at": "2026-04-29T17:12:00Z",
  "has_refresh_token": false,
  "status": "invalid",
  "mcp_probe": {
    "method": "initialize",
    "http_response": {
      "status_code": 401,
      "content_type": "application/json",
      "body": "{\"error\":\"invalid_token\"}",
      "body_truncated": false
    }
  },
  "refresh": {
    "status": "no_refresh_token",
    "http_response": null
  }
}
```

`mcp_probe` reports the MCP handshake step that failed, here `initialize` with a 401 in its `http_response`. `refresh` reports how the attempted refresh turned out, here `no_refresh_token` with a null `http_response`. Keep the two status fields apart: the top-level `status` is `valid`, `invalid` or `unknown` and tells you what to do next, while `refresh.status` describes only the refresh attempt.